**Q: I'm writing a parser before I make my first call. What comes back when I retrieve one domain rule of a Claude Tag Bundle?**

The Claude API's beta Get Bundle Domain endpoint returns a `BetaClaudeTagBundleDomain` object, which represents one network rule of a Bundle. Its example 200 response has eight top-level fields:

- `id`, shown as `"apr_01SvpyRQK3nN6eH9uhRA7n1q"`
- `action`, an object
- `bundle_id`, shown as `"capp_011CZkZjLP1cWxj5EtMmdgbq"`
- `created_at`, shown as `"2026-12-01T17:00:00Z"`
- `match`, an object
- `read_only`, shown as `false`
- `type`, with the value `"bundle_domain"`
- `updated_at`, shown as `"2026-12-01T17:00:00Z"`

These names come from the example response, where `action` and `match` are the two fields holding nested objects.